**The shape of a stakeholder summary in Anthropic's commercial-legal plugin**

Anthropic's claude-for-legal repository on GitHub contains a commercial-legal plugin, and one of its skills, stakeholder-summary, turns a finished contract review into a short note for a business reader. The skill does not analyze the contract itself. Two other skills, vendor-agreement-review and saas-msa-review, produce the full memo, and stakeholder-summary tells Claude to read that memo and compress it: "Don't re-review the contract — read the review."

The output starts with a work-product header, which Claude is told to take from the `## Outputs` section of `~/.claude/plugins/config/claude-for-legal/commercial-legal/CLAUDE.md`. The header is not the same for everyone. It differs by user role, as set out under `## Who's using this`. Directly beneath it, the template carries a comment about forwarding:

```markdown
[WORK-PRODUCT HEADER — per plugin config ## Outputs]
<!-- Remove the header above if forwarding outside the legal-privileged circle (e.g., to a business stakeholder, counterparty, or vendor). Confirm the correct marking for your jurisdiction and matter before forwarding. -->

**[Counterparty] [Agreement type]** — [READY TO SIGN | NEEDS CHANGES | BLOCKED]
```

The bold title line names the other party and the kind of agreement, then gives one of those three verdicts. Four blocks follow it. The first is a paragraph on what the agreement does in business terms: "this is the contract for the dashboard tool the marketing team wants" rather than "Master Services Agreement for the provision of cloud-based analytics." The second is a paragraph on the catch, meaning whatever would surprise the stakeholder later if nobody mentioned it now. A checklist headed "What you need to do" comes third, and an "Approval" line ends the summary by stating who is approving and the expected timing.